**I've run change control for years, and a one-call prompt edit makes me nervous. How do teams keep a review gate with Claude Managed Agents?**

Move the gate from creating a version to promoting one. `agents.update` has no approval step of its own, so production callers should always pin an explicit version, and that number goes under change control. In Python, with `version` read from config:

```python
session = client.beta.sessions.create(
    agent={"type": "agent", "id": AGENT_ID, "version": version},
    environment_id=ENV_ID,
)
```

Anyone can then create v2, v3 or v10 of the agent, and those versions sit on the server with no traffic. One goes live only when the config value telling production callers which version to pass is updated, and that update goes through your normal review process. The gate covers only callers that pin, since a bare agent ID always gets the latest version.